If Claude's running session in a Slack channel ends and a new session takes over, a change to the plugins of a Bundle used by that channel is one possible cause. Sessions using that Bundle also run the hooks and MCP servers of any plugin that was added, so the change brings executable code with it. Claude Enterprise organizations trigger both outcomes through the Bundle plugins update of the Claude Tag API, currently in beta.